ZDR terms are the terms that a platform needs, on certain Claude models, before it offers its end customers zero data retention (ZDR) in promptable offerings. The platform's Anthropic account team can say whether the requirement covers the models on offer and by what date user profiles, the per-customer records that attribute requests, must be set up. Offering any model with standard data retention doesn't call for the ZDR terms.